**Q: My skills folder is at `/mnt/memory/skills` in the sandbox. I can just point `sandbox_path` there in my Terraform Bedrock agent, right?**

No. In the Anthropic Terraform provider (`anthropics/anthropic`, in public beta), the `anthropic_beta_bedrock_agent` resource defines a Managed Agents agent on Amazon Bedrock. Its `skills.sandbox_path` block has an optional `path` string, which is the absolute path of a folder. That path can't be `/mnt/memory` or anything under it, because sessions write there.

Three other limits apply. The path can be up to 1024 printable ASCII characters, it can't contain a ".." segment, and it can't contain a template variable. The provider's example uses this value:

```terraform
skills = [{ sandbox_path = { path = "/workspace/skills" } }]
```